**Q: With the `docx` JavaScript library I can just drop `new PageBreak()` between two paragraphs to start a new page, right?**

No. A standalone `new PageBreak()` creates invalid XML that Word cannot open, a warning marked critical in the `docx-js.md` tutorial from the resume-generator demo of anthropics/claude-agent-sdk-demos. A `PageBreak` must always sit inside a Paragraph's `children`. There is also a second route that needs no `PageBreak` object: setting `pageBreakBefore: true` on a Paragraph makes that paragraph start on a new page.

```javascript
// Wrong
new PageBreak()

// Correct: manual page break
new Paragraph({ children: [new PageBreak()] }),

// Alternative: page break before a paragraph
new Paragraph({
  pageBreakBefore: true,
  children: [new TextRun("This starts on a new page")]
})
```